**Alternatives to session-scoped tasks in Claude Code**

Cloud scheduled tasks, GitHub Actions and Desktop scheduled tasks are the three options for cron-driven automation that needs to run unattended, since Claude Code's session-scoped tasks fire only while a session is running and idle.

* **Cloud scheduled tasks** run in the cloud on a schedule, via API call, or on GitHub events.
* **GitHub Actions** uses a `schedule` trigger in CI.
* **Desktop scheduled tasks** run locally on your machine.